**Q: My platform mounts an identity token on disk and rotates it. Will the Anthropic SDK keep using a stale copy, or do I have to restart the process?**

No restart is needed to pick up the new JWT if you give the SDK the file path. For Workload Identity Federation (WIF), the exchange of an identity provider's JWT for an Anthropic token, set `ANTHROPIC_IDENTITY_TOKEN_FILE`:

```bash
export ANTHROPIC_IDENTITY_TOKEN_FILE="/var/run/secrets/anthropic.com/token"
```

The SDK reads that file again on every exchange, so a projected token that rotates on disk is always current.

The alternative, `ANTHROPIC_IDENTITY_TOKEN`, holds the literal JWT string (something like `eyJhbGciOiJSUzI1NiIs...`). It is meant for platforms that inject the token as an environment variable rather than a file. The environment-variable federation path needs one of the two.